Two sets of requirements meet in an OAuth app that does more than sign people in. When you test it and publish it from the Claude Console, you follow one feature's process, while the sign-in rules still bind the app the whole time. This is the arrangement for an app that combines Sign in with Claude, which is in beta, with Linked billing: Linked billing supplies the testing and publishing steps, and Sign in with Claude's rules continue to apply.